A 30-second highlight reel made from a video is the example that one Claude marketplace listing gives for what it calls "Quick Cut." The suggested wording for the request is "Create a 30-second highlight reel from this video." This use is listed for Adobe for Creativity, the plugin whose Adobe Creative Cloud tools cover video along with images, vectors, and design.